**The worker that writes but has no connectors**

Three tools and zero connectors define one of the leaf workers, or subordinate agents, in Anthropic's managed-agent template for pitch decks. The tools are `Read`, `Write` and `Edit`, and the connector list is given as None. Holding `Write` makes this worker the template's designated Write-holder. Its name is `deck-writer`, and it belongs to the Pitch Agent managed-agent template in the anthropics/financial-services repository on GitHub.